The founder of a small software training business opens a deal and suspects that the to-do, the expected signing date and the dollar figure are all outdated. Which ones really need editing? In the cleanup example for the crm-autopilot skill in Anthropic's Small Business plugin, each HubSpot field is tested against recent email.

The next step reads "send pricing," but an Apr 18 email shows that pricing was already sent and confirmed, so the skill proposes "wait for legal review sign-off." The close date is May 15, but the customer wrote that signing "should be mid-June," so it proposes June 15. The amount is USD 18K, and the email confirms 50 seats at USD 360, which equals USD 18K, so that item gets no action. Two fields get proposals because the email contradicts them, and the matching one stays as it is.